**Q: Which AWS service is behind the AWS Web Search plugin for Claude?**

It uses Web Search on Amazon Bedrock AgentCore. AWS Web Search, a plugin in the Claude marketplace, relies on that service to give Claude current information from the web. The plugin's listing puts it this way: "Give Claude current information from the web with Web Search on Amazon Bedrock AgentCore." The web index behind the results is operated by Amazon, and each search passes through an AgentCore Gateway that sits in the user's own AWS account.